**Setup mistakes when verifying the Access Transparency log**

Forgetting to set `ANTHROPIC_COMPLIANCE_ACCESS_KEY`, omitting or mistyping a flag, or pointing at a state file that is unreadable or tied to a different log origin are all setup problems in checking the transparency log (beta). A `401` or `403` rejection of the Compliance Access Key belongs in the same group when it arrives before any signed checkpoint has verified. Anthropic's `axt-verify` tool classes these as usage or configuration errors and signals them to your scheduler with exit status `2`.